A shared deployment template at a podcast-hosting company sets `ANTHROPIC_LOG=error` for every service. The show-notes generator is misbehaving, and its developer needs full detail from this one service without editing the template.

The Anthropic TypeScript SDK reads its log level from two places: the `ANTHROPIC_LOG` environment variable and the `logLevel` client option. When both are present, the client option takes priority, so one line in the constructor is enough:

```typescript
const client = new Anthropic({
  logLevel: "debug" // overrides ANTHROPIC_LOG
});
```

This client now shows all log messages: debug, info, warnings and errors. The `'debug'` level records HTTP requests and responses with their headers and most bodies. Some authentication-related headers are redacted, but sensitive data inside request and response bodies might be visible in the resulting logs.